A ski resort's operations assistant checks lift status, wind readings and staff rosters. It gives Claude a set number of tokens for reasoning, and the developer wants to know which older models can keep that setup and still reason after each lookup.

The setup is manual extended thinking, `thinking: {"type": "enabled", "budget_tokens": N}`, the legacy mechanism on the Claude API. Reasoning between tool calls is interleaved thinking, and in manual mode it takes the `interleaved-thinking-2025-05-14` beta header. Four models honor that header:

- Claude Sonnet 4.6 (`claude-sonnet-4-6`), where the header is deprecated.
- Claude Opus 4.5 (`claude-opus-4-5-20251101`), a model that is deprecated on Anthropic-operated platforms.
- Claude Sonnet 4.5, which is retired except on Amazon Bedrock (`bedrock-runtime`).
- Claude Haiku 4.5 (`claude-haiku-4-5-20251001`).

Claude Sonnet 4.6 also supports adaptive thinking, `thinking: {"type": "adaptive"}`, which interleaves automatically. The other three models support manual extended thinking only.